**We opened the assistant turn with a curly brace to get JSON. On Claude 4.6 I see two ways forward. Which one do I try first?**

Begin with the prompt. Claude 4.6 and later models, along with Claude Mythos Preview, return a 400 error for that opening brace because it is a prefill on the last assistant turn. The first thing to try is describing your structure and asking Claude to conform to it. Newer models can reliably match complex schemas when told to, especially if your code retries on a bad result.

The second route is structured outputs, the Claude API feature designed specifically to make responses follow a given schema. The same two choices apply if you prefilled to force YAML or a similar structure.